**Q: Rank my choices for image-heavy chats on a preserved-thinking model, please. Best to worst.**

Preserved thinking is the Claude API check, on models such as Claude Fable 5.2 and Opus 5.5+, that ties each `thinking` block to the unchanged history before it. In order of preference:

1. Downscale images at ingestion so that keeping all of them is affordable. This is the only option that loses nothing.
2. Return generated or fetched images inside the `tool_result` of the tool that produced them, where server-side context editing can clear them.
3. Apply a deterministic client-side cap with headroom, only if unavoidable. Each time the cap is crossed is still an edit that costs the later reasoning.

The Files API (`file_id`) is outside this ranking as a size control. It keeps bytes from drifting between turns and is not a cap.